An External Storage ID takes one of two forms in the Anthropic Terraform provider. Ordinarily it begins with `estrg_`. For storage reached through Claude Platform on AWS whose `provider_config.type` is `aws`, it is instead the bucket ARN, `arn:<partition>:s3:::<bucket_name>`, with `<partition>` standing for the partition of the bucket's region. The `anthropic_beta_external_storage` data source reports the ID in its read-only `id` and takes it as a String in its single required argument, `external_storage_id`.